The old release's `agent_identity.direct.audiences` setting carries a restriction when you roll back a self-hosted Claude Managed Agents server that uses workload authorization grants (beta). For every authorization server, both the issuer URL and the token endpoint must be absent from it. If either one were listed, an MCP server could offer an agent token there as a grant, the short-lived JWT that is traded for an access token.